**A short glossary of Claude extended thinking**

**Extended thinking.** A Claude API setting that gives the model a fixed thinking budget. It is deprecated and intended for earlier models where adaptive thinking isn't available. Five models support it: `claude-opus-4-6`, `claude-sonnet-4-6`, `claude-opus-4-5-20251101`, `claude-haiku-4-5-20251001` and `claude-mythos-preview`.

**`budget_tokens`.** The field inside `thinking` that holds the budget and determines how deeply Claude thinks. The lowest accepted value is 1,024, and 1,024 itself passes. Anything below it returns a 400 with the text `thinking.enabled.budget_tokens: Input should be greater than or equal to 1024`.

**Effort.** A control separate from the budget. On Claude Opus 4.5 with extended thinking, effort influences the entire response and operates together with the budget. The depth of the thinking still comes from `budget_tokens`.

**Interleaved thinking.** Thinking that happens after tool results, partway through a turn. With extended thinking it requires the `interleaved-thinking-2025-05-14` beta. A request without the beta gets one round of thinking, at the opening of the turn, and none once tools return. The beta helps only on models where interleaving works, and Claude Opus 4.6 is not one of them.

**Stable (platform status).** The status that extended thinking has on each of seven platforms:

- Claude API
- Claude Platform on AWS
- Amazon Bedrock
- Amazon Bedrock (bedrock-runtime)
- Claude Models on Google Cloud (Anthropic managed)
- Claude Models on Google Cloud (Google managed)
- Microsoft Foundry

The stable status and the deprecation both apply to extended thinking at once, and the model list above still limits which requests can use it.